**A `tool_result` with `is_error: true` for rejected input**

A `tool_result` marked `is_error: true` tells Claude that its `eager_input_streaming` tool input failed validation, so it can retry. It applies when the Claude API client still holds the `tool_use` block: a manual loop after `finalMessage()` or `get_final_message()`, or raw SSE. The tool is not run, and the raw text is returned under `INVALID_JSON`. Produce that wrapper with a JSON library so quotes are escaped; string concatenation will not do it.

```json
{
  "type": "tool_result",
  "tool_use_id": "toolu_01...",
  "is_error": true,
  "content": "{\"INVALID_JSON\": \"<the unparseable input you received>\"}"
}
```